A designer is leaving on Friday, and Ingrid in IT is updating the leaver checklist for the agency's Claude Enterprise organization. The designer linked the ticket tracker to Claude herself, while her drive access was provisioned centrally. Ingrid wonders whether the checklist needs two different procedures.

One path covers both. Each of those links is a connector, which gives Claude access to another application. Members get connectors in two ways: by connecting their own account, which is the default, or through Enterprise-managed authorization (EMA), where the organization provisions access through its identity provider (IdP). Offboarding runs through the IdP either way. Ingrid can write a single step, offboarding the designer in the identity provider, and it applies to the self-connected tracker as well as the EMA-provisioned drive.